The group accountant of a company with several legal entities is weighing whether Claude's link to NetSuite takes the shape of the business into account. He looks for tools that mention entities and ledgers. The NetSuite listing in the Claude marketplace, at claude.com/marketplace/plugins/oracle-netsuite, includes four that bear on his question: `ns_getSubsidiaries`, `ns_getAccountingBooks`, `ns_getAccountingContexts` and `ns_getNexusIds`. All four names start with `ns_get`, and they end in subsidiaries, accounting books, accounting contexts and nexus IDs respectively. Two of them look alike, so he notes that `ns_getAccountingBooks` and `ns_getAccountingContexts` are separate entries. The listing, which connects Claude to NetSuite data for analysis and insights, names these tools without explaining what each returns.